**Q: One of my tools lives in a profile folder srt doesn't list. How do I make it readable in every Windows session?**

Add it to the profile grant, Anthropic Sandbox Runtime's on-disk read access to per-user tool directories on Windows (alpha). Pass `profileInclude: ['tools\\cargo']` to the install, pass `include: [...]` to `grantWindowsProfileRead()`, or use the command line:

```
srt-win profile grant --include <path>
```

The flag is repeatable, and the path is absolute or relative to the profile. Additions are recorded with the grant, appear as `extraInclusions` in its status, and stay on later runs that do not name them. With `replaceInclusions: true` (`--replace-includes`), the list you give becomes the whole added list. Nothing removes a built-in entry.